Claude Platform 101 is the course to take before Claude Academy's "Tool use with the Messages API" for any developer who hasn't written the tool loop by hand at least once. In that loop, Claude calls a developer-defined tool, the developer's code runs it, and the result returns to Claude. "Tool use with the Messages API" skips this first round trip and concentrates on improving tool use that already works.